**Pallet measurements tucked inside an object**

A freight broker's quoting assistant on `claude-opus-5-6` sends shipments to a function that expects measurements grouped in a sub-object and a lane code in a fixed pattern. The developer keeps adding sample JSON to the prose explanation.

For tools with nested objects, complex inputs or format-sensitive parameters, the Claude API offers `input_examples`, an optional array of sample input objects in the tool definition. The examples are schema-validated: each must be valid under the tool's `input_schema`.

```json
{
  "name": "quote_pallet",
  "description": "Returns a price quote for shipping one pallet on a lane. Use it only for single-pallet requests. It does not book the shipment.",
  "input_schema": {
    "type": "object",
    "properties": {
      "lane": {"type": "string", "description": "Origin and destination codes, e.g. HAM-LYS"},
      "size_cm": {"type": "object", "description": "Length, width and height in centimetres"}
    },
    "required": ["lane", "size_cm"]
  },
  "input_examples": [
    {"lane": "HAM-LYS", "size_cm": {"length": 120, "width": 80, "height": 150}}
  ]
}
```

The examples supplement the `description`. A clear description is still the priority and should be written first.